To tell a main-loop turn from a subagent's or teammate's turn in a Claude Code mod, check `e.agentId`, which the main loop lacks; this became necessary when version 2.1.299 (October 14, 2026) widened the `turn.start` hook to cover all of those turns. A mod wanting a skill's file path, plugin name, source or frontmatter found them passed to `skill.prompt` from that release on. Recording queue entries in the transcript that differ from the prompt actually sent became possible through the new `queue` door on `session.append`.